**Worked example: Apollo 11, with and without a graph**

The Claude Cookbook knowledge graph guide builds a graph from six Wikipedia summaries about the Apollo program and then asks: "Which locations are connected to people who were part of Apollo 11, and how?" This is a multi-hop question, since person-to-mission and person-to-location facts can come from different documents. The notebook supports the chaining by serializing the two-hop neighborhood of the node "Apollo program" as text triples and including them in the prompt.

Both versions of the question go through one Messages API call in the Anthropic Python SDK:

```python
SYNTHESIS_MODEL = "claude-sonnet-5-5"

response = client.messages.create(
    model=SYNTHESIS_MODEL,
    max_tokens=4096,  # leaves room for adaptive thinking before the answer
    messages=[{"role": "user", "content": prompt}],
)
```

In the first run, `prompt` was the question alone. `claude-sonnet-5-5` drew on pretraining and listed many places, including birthplaces, schools and mission sites.

For the second run, `prompt` also held the triples. The model named the Moon as the only location directly linked to Apollo 11 people and cited edges such as `(Neil Armstrong) --[walked on]--> (Moon)`. It kept those direct edges apart from indirect chains, like the one from Apollo 11 through the Apollo program to Kennedy Space Center and Merritt Island. It also stated where edges were missing: Armstrong had no explicit "part of" edge, and Michael Collins had no direct edge to any location.

The first answer may be correct, because Apollo 11 is famous. The second can be traced, because every claim cites an edge extracted from a specific document. Had the corpus been private and unknown to Claude, only the second approach would have worked.